**Briefing: the raw video capture example in the Zoom plugin for Claude**

*What the plugin is.* According to its README, the Zoom plugin is a Claude plugin for planning, building and debugging Zoom integrations. The README says that it helps choose the right Zoom surface, shape implementations, debug failures and route into the right Zoom references, without making the user read the whole documentation tree first. It is kept under `partner-built/zoom-plugin` in Anthropic's GitHub repository `anthropics/knowledge-work-plugins`.

*Where the example fits.* Among the plugin's skills is one for the Zoom Video SDK on Linux. That skill's `examples` folder holds the file `raw-video-capture.md`, headed "Raw Video Capture (Linux)".

*What the example offers.* The pattern is presented as a minimal starting point for two linked jobs. The first is frame capture, which means obtaining the single images, or frames, that a video consists of. The second is downstream processing, the handling of those frames once they have been obtained.

*When the example says to use it.* Raw video capture is recommended when frames are needed for any of three uses: streaming to a third party, computer vision (software that analyzes the content of images), or recording and transcoding (saving video, or converting it to a different encoding).

*An illustration.* Suppose one developer wants to feed video into an image-analysis program on Linux, and another wants to save video and convert it to a new encoding. The first falls under computer vision and the second under recording/transcoding, so the Zoom plugin's example points both of them to raw video capture as a minimal place to start.